**Q: I have my export zip on the new machine. How do I load it into Claude Desktop on 3P, and which button do I pick when it asks whose file it is?**

Set up Claude Desktop on third-party (3P) on the new device first, with import turned on by your administrator. Go to **Settings > Import & export**, click **Import…**, click **Choose file…**, and select the zip file. Continue to the **Review** step and click **Import**. When the app asks whether the file is your own export, click **Import as my own**, but only for a file that you made yourself. The other choice, **Import sessions only**, imports the sessions and only the projects and attached files that they use. The import adds to the data on the device and replaces nothing.